Launch is still weeks away at a construction company, and the project manager leading the Claude Enterprise rollout assumes measurement can wait until there is data. Adoption can't be measured before members have access, but this is the moment to decide what to measure. He drafts a pace goal, which says which groups should be active by when and what counts as on track versus behind. He chooses the group he most expects to lag, the site supervisors, and decides now what a flat number there would prompt first: asking their lead whether they have had their enablement session. He then takes the draft to stakeholders and finalizes the checkpoints with them rather than alone, because unit leaders own what their teams can absorb. Once members are in, he reads the dashboard against that goal.